**Do I pass my `CustomID` to `Retrieve`?**

*Beginner question. I labeled my request "req-1" when creating a Claude message batch in C#. Is that label what I hand over when checking progress and fetching results?*

No, both calls take the batch's own identifier. The object returned by `client.Messages.Batches.Create` in the Anthropic C# SDK carries an `ID` property, and that value is the argument for `Retrieve` and for `ResultsStreaming`:

```csharp
batch = await client.Messages.Batches.Retrieve(batch.ID);

await foreach (var item in client.Messages.Batches.ResultsStreaming(batch.ID))
{
    Console.WriteLine(item.CustomID);
}
```

`batch.ID` identifies the whole batch. Your `"req-1"` label identifies one request within it and comes back as `item.CustomID` on that request's result.